An artifact from a Claude app's eval, such as a large input PDF, can appear in the report as a download link while a smaller one is embedded. File size explains the difference, and the cutoff is roughly 2 MB. Above that size the claude-api skill's full report viewer keeps only a link to download the attachment. Below it, the viewer inlines the file into `report.html`.